**I noticed the Treblle plugin has a "Verified" label in the Claude marketplace. I take that to mean Anthropic has confirmed who the developer is. Have I got that right? And which category is it filed under?**

Yes, that is what the label means. Verified is the developer tier shown on the Treblle plugin's listing in the Claude plugin marketplace, and the marketplace explains it this way: "Verified plugins come from developers whose identity Anthropic has verified." The statement is about the identity of the developer behind the plugin. As for where it is filed, the Treblle plugin appears under two categories, Engineering and APIs. That placement fits its purpose, which is read-only access to Treblle data such as APIs, endpoints and specifications.